**Exceptions to Failure handling for files**

**Failure handling** in Claude Enterprise Inference hooks decides what happens when the AI security server delivers no verdict. For a file, **Block the request** normally refuses it and **Allow the request** lets it proceed (file checks are in beta). Two exceptions apply. Some failures can refuse a file under either setting, even with file checks off. And if Anthropic can't read whether the organization may use Inference hooks, a file proceeds unchecked under **Block the request**, and the organization's size limit doesn't apply.